**Code review: a Claude Code `managed-settings.json` for MCP and skills**

The author's stated goal is to stop developers from bringing their own MCP servers, skills, and hooks into Claude Code.

```json
{
  "strictPluginOnlyCustomization": ["skills", "mcp", "hook"]
}
```

**Comment 1: `"hook"` is not a surface name.** The recognized names are `"skills"`, `"agents"`, `"hooks"`, and `"mcp"`. Claude Code ignores a name it doesn't recognize instead of failing the settings file. That tolerance lets administrators add new surface names before all clients have updated, but here it means the misspelled entry leaves hooks unlocked. Change it to `"hooks"`.

**Comment 2: `"mcp"` is narrower than the goal.** It stops servers defined in `~/.claude.json` and `.mcp.json`. Four groups continue to load: servers from `managedMcpServers`, claude.ai connectors, servers passed with `--mcp-config`, and servers from plugins other than skills-directory plugins (the plugin folders under `~/.claude/skills/` or `.claude/skills/`). If we also deploy `managed-mcp.json`, its exclusive control decides which servers load.

**Comment 3: `"skills"` reaches into MCP too.** MCP servers can supply skills. The skills lock blocks the ones that come from servers added by users, projects, or `--mcp-config`. So with this file alone, a `--mcp-config` server loads while its skills don't. Skills from claude.ai connectors still load.

**Comment 4: two companion keys are missing.** Plugins remain a way in, so add `strictKnownMarketplaces` to choose which marketplaces users can install plugins from. Add `disableSideloadFlags` as well, which rejects the CLI flags that sideload plugins, agents, and MCP servers for a single run.

Requesting changes on comments 1 and 4.